**Code sessions that still prompt on every write call**

Code sessions in Claude Desktop 20.12914.0 or later can normally hold a lasting approval for a local Microsoft 365 connector write tool, but Claude still asks before every call in two cases. One is a session on an SSH host that runs a Claude Code version earlier than 2.1.301. The other is a `toolPolicy` that allows the tool only by a wildcard such as `outlook_*`. With such a wildcard, the prompt in a task offers **Allow for this task** as the longest approval.